**Qrp: a marketplace plugin for cryptographic inventory**

Qrp is a plugin offered in the Claude marketplace, at claude.com/marketplace/plugins/qrp. Its listing presents it as "a local cryptographic inventory for developers and AI agents that carries verifiable coverage and its own limits inside the CBOM." CBOM stands for cryptographic bill of materials, a record of the cryptography that a piece of software uses. Three ideas in that description define the product as its listing frames it. The inventory is local. Its intended users include AI agents as well as human developers. And the CBOM it produces contains not only the findings but also verifiable coverage and a statement of the inventory's limits.

The plugin is made of two parts. The first shares the plugin's name, Qrp, and it runs on the user's own computer. The second is called pqc-scan.

According to the listing, pqc-scan has two jobs. It takes stock of the cryptography in a codebase that a quantum computer would break, and it reports whatever the scan was unable to read. The second job matches the description of the plugin as a whole, in which the limits of the inventory travel inside the CBOM alongside its coverage. The listing says pqc-scan should be used when someone asks about post-quantum readiness, about a cryptographic inventory or about a CBOM. Post-quantum readiness refers to how prepared a system is for quantum computers that could break some of its cryptography.